**Response body: "In order to access this model..."**

The message beginning "In order to access this model" identifies a Claude API rejection for an unmet retention requirement. It accompanies a 400 status from Claude Opus 5.6 and Claude Fable 5.2, 5.1 and 5, which are Covered Models: they require 30-day data retention unless the organization qualifies for zero data retention with them.

```json
{
  "type": "error",
  "error": {
    "type": "invalid_request_error",
    "message": "In order to access this model, your organization or workspace must have data retention enabled."
  }
}
```

Claude Mythos 5.2, 5.1 and 5 don't use this body; they answer with a 404 `not_found_error`.